Suppose a monitoring script for a self-hosted Claude Managed Agents environment (beta) is installed on the same host as the worker, with the organization API key in the host's environment. Agent tool calls are now exposed to an organization-scoped credential. Move the script off that host and authenticate it there with the organization key. The queue statistics and stop endpoints also take the environment key, but calling from outside with the organization key is the advised setup. The variable to leave unset on worker hosts is `ANTHROPIC_API_KEY`.